**Q: HPLC to Allotrope Simple Model: Column Temp maps to `column_oven_temperature`, correct? And the rest?**

Correct. The field classification guide of the instrument-data-to-allotrope skill, in Anthropic's Bio-Research plugin, maps Column Temp to `column_oven_temperature`. It lists seven chromatography (HPLC) mappings to Allotrope Simple Model (ASM) fields:

| Instrument field | ASM field |
|---|---|
| Sample ID | `sample_identifier` |
| Injection Volume | `injection_volume` |
| Retention Time | `retention_time` |
| Peak Area | `peak_area` |
| Peak Height | `peak_height` |
| Column Temp | `column_oven_temperature` |
| Flow Rate | `flow_rate` |

Because the guide derives these from the Benchling allotropy library, it says to consult the parser source code for your particular instrument when you need authoritative mappings.